`messages.create` in the Anthropic Python SDK can return a bare classification label with thinking (Claude's up-front reasoning) off. This example uses Claude Haiku 5.5, which accepts `"disabled"` at `high` effort or lower:

```python
client = anthropic.Anthropic()

prompt = (
    "Classify this support ticket as billing, bug, or feature "
    "request. Reply with the label only: The export button "
    "does nothing when I click it."
)

response = client.messages.create(
    model="claude-haiku-5-5",
    max_tokens=1024,
    thinking={"type": "disabled"},
    messages=[{"role": "user", "content": prompt}],
)

for block in response.content:
    if block.type == "text":
        print(block.text)
```

Running it on Claude Sonnet 5.5 takes two edits: the model becomes `"claude-sonnet-5-5"` and the type becomes `"between_tools"`.